**Finding out how your code works by asking Claude**

"Where is the retry logic, and what happens when it gives up?" is the sort of question that depends on a specific codebase, and so is "Explain how request authentication works in this repository." You can put questions like these to Claude after adding repository content to a conversation or project with the GitHub integration. Keep them about the files, because Claude doesn't see commits, pull requests, issues, or repository metadata.